Someone building a code-review helper in Go wants the agent to have both the project's files and GitHub's MCP server, and assumes one login setting covers both. Claude Managed Agents has two places for these secrets. The repository is mounted as a session resource, and that resource has its own `AuthorizationToken`. The credential for the GitHub MCP server is held in a vault, a container for MCP logins, which the session attaches through `VaultIDs`.

```go
session, err := client.Beta.Sessions.New(ctx, anthropic.BetaSessionNewParams{
    Agent:         anthropic.BetaSessionNewParamsAgentUnion{OfString: anthropic.String(agent.ID)},
    EnvironmentID: environment.ID,
    VaultIDs:      []string{vault.ID}, // GitHub MCP credential
    Resources: []anthropic.BetaSessionNewParamsResourceUnion{
        {
            OfGitHubRepository: &anthropic.BetaManagedAgentsGitHubRepositoryResourceParams{
                URL:                "https://github.com/org/repo",
                MountPath:          anthropic.String("/workspace/repo"),
                AuthorizationToken: "ghp_your_github_token", // repository token
            },
        },
    },
})
```

Both settings are passed in the same `client.Beta.Sessions.New` call in the Go SDK's beta namespace.